The same pricing, the same rate limits, and the same waitlist access as on Claude Opus 4.6 applied when Claude Opus 4.7 got a faster output option on May 12, 2026. Output tokens were generated significantly faster, and the price was premium. A request opted in by combining `model: "claude-opus-4-7"` with `speed: "fast"` and including the `fast-mode-2026-02-01` beta header. This option, then a research preview, is called fast mode.